A skill that already exists on Claude Platform gains another version through a `POST` request in the Skills API. The path names the skill by its ID and then ends in `versions`:

```
POST /v1/skills/{id}/versions
```

The operation's name is Create Version. Versions matter when a skill is attached to a Managed Agents agent, because the skill reference has an optional `version` field that takes `"latest"` (the default) or a specific version number.